An audiobook producer's runbook tells the on-call developer to "open Security Center" in claude.ai, while a colleague's chat message says to "look at Security posture." The developer scans the sidebar of Organization settings for the first name, doesn't find it, and starts to suspect that the company has access to only one of two tools.

There is a single place with two labels. In claude.ai Organization settings, the sidebar item reads **Security posture**, and clicking it opens a page headed **Security Center**. That page compares the organization's Claude settings with the security controls that Anthropic recommends. The runbook step becomes clear once it gives both names in order: go to Organization settings, choose Security posture in the sidebar, and confirm that the heading says Security Center.